**When does a streamed strict tool call show up whole at the end instead of piece by piece?**

Two cases are known examples in the Claude API. One is a request that has a JSON output format, and the other is a request governed by Inference hooks. In both, a call to a strict tool (one defined with `strict: true` so that its inputs follow your schema) arrives in full when it ends. If you added a JSON output format and your parameter-by-parameter progress display stopped updating, this delivery pattern explains it. Treat those cases as examples and not a complete list: strict input can arrive all at once or one parameter at a time, so support both.